A trial lawyer is drafting a motion in a state court and wants to see how the assigned judge has ruled before. His co-counsel, meanwhile, needs European law on a related point.

Three MCP connectors, which link Claude to outside legal systems, cover legal research and case law in Anthropic's article "Claude for the legal industry." Trellis serves the trial lawyer: the article describes it as the largest state trial-court dataset in the US, with dockets, rulings, verdicts and filings for judge and opposing-counsel analytics and motion drafting. Legal Data Hunter serves co-counsel, with 31M+ documents from 160+ jurisdictions, including EU consolidated law, case law from supreme and constitutional courts, and official doctrine. Midpage connects Claude to a case law database for complex legal research, opinion review and work product, with everything hyperlinked to real sources for verification.